**Code Review for Claude Code: review triggers**

Code Review for Claude Code lets each repository have its own review trigger, the setting that decides when reviews run. There are three: "Once after PR creation," "After every push," and "Manual." The first runs a single review when a GitHub pull request (PR) is opened or marked ready for review. The repositories table in the Code Review section also shows each repo's average cost per review, based on recent activity. Team and Enterprise plans without zero data retention can use the feature.